**Can someone list which Compliance API endpoint returns which 404 text for generated files and artifacts?**

All of these have type `not_found_error`:

| Endpoint | Possible message |
| --- | --- |
| Generated-file metadata | `Generated file not found` |
| Generated-file content | `Generated file content not found` or `File content not found` |
| Either generated-file endpoint | `File not found` or `Chat conversation not found` |
| Either artifact endpoint | `Artifact version not found` |

Which text you get depends on the endpoint, the form of the ID and what is missing. The remedy doesn't vary: call Get chat messages for the chat that the ID came from and continue from what it shows. Messages might be reworded, so match on status and type.